A move between projects is one of the causes of changed rows for a past month in Claude Platform's Usage and Cost Analytics API (beta header `analytics-usage-cost-2026-08-24`). Some usage from before December 15, 2026 (UTC) can change projects, and such a move leaves the organization's total unchanged. So if the total changed along with the rows, usage and cost themselves changed, which the API's data freshness rules allow.